A food-truck scheduling app already starts its agent stack with an extra Compose file, `docker-compose.local.yml`, that its developer wrote. He now wants the outbound proxy loaded as well, without dropping his own file.

In self-hosted Claude Managed Agents, that proxy is the egress gateway, `cma-egress`, and the Compose stack loads it from `docker-compose.egress.yml`. A `COMPOSE_FILE` line in `.env`, beside `docker-compose.yml`, names the files to load. The basic value is `docker-compose.yml:docker-compose.egress.yml`, and any other Compose file goes on the same line:

```bash
unset COMPOSE_FILE
echo 'CMA_EGRESS__ALLOWED_HOSTNAMES=api.github.com' >> .env
echo 'COMPOSE_FILE=docker-compose.yml:docker-compose.egress.yml:docker-compose.local.yml' >> .env
docker compose up --build -d
```

The `unset` matters if his shell has a `COMPOSE_FILE` variable, because the shell's value overrides the one in `.env`. The `CMA_EGRESS__ALLOWED_HOSTNAMES` line lists the hosts that the gateway connects to.